# Questions about observing a workflow-only agent

These answers concern Claude Managed Agents (beta, header `managed-agents-2026-04-01`) and use the Python SDK. A workflow run is a program, written by the agent, that the server runs in the background to coordinate many agents.

**How do I create an agent that uses workflows but doesn't delegate to subagents?**

Give `multiagent` the type `"multiagent_20261001"`, enable `workflows`, and disable `subagents` explicitly. That last step matters because this type starts with both features on.

```python
agent = client.beta.agents.create(
    name="Contract Reviewer",
    model="claude-opus-5-6",
    system="When you're asked to review more than a few contracts, start a workflow run.",
    tools=[{"type": "agent_toolset_20260401"}],
    multiagent={
        "type": "multiagent_20261001",
        "workflows": {"type": "enabled"},
        "subagents": {"type": "disabled"},
    },
)
```

**Does this work on Amazon Bedrock?**

No. There the `multiagent` block accepts only the `coordinator` type.

**Where do a run's events show up?**

They arrive on the event stream of the session itself.

**Can I see what one particular agent in the run is doing?**

Yes. Every agent in a run does its work in a session thread, which is available to list, read and stream.

**What is special about a session thread?**

In multiagent orchestration, the thread of each agent has an event stream of its own. The operations on threads are listing, interrupting, archiving and reading events, and tool permissions can be handled across threads.

**The run seems to have stopped partway. What should I check?**

Check whether the session has spent up to its budget, since that pauses runs. They continue once the budget is raised or removed, unless an interrupt paused them as well.